**A Save button hidden on the phone**

A site foreman opens a punch-list editor in Claude on his phone and can't reach Save, because the message box sits on top of it. Lena, the developer, pinned the button to the very bottom of the screen.

Her editor is an MCP App, an interactive interface within Claude's conversation. In full screen mode on mobile, the app fills the entire screen, and Claude's chat input and navigation bar are overlaid on top of it. Critical UI such as Save must stay within the safe area, the region those overlays don't obscure. Its insets arrive as pixel values in `hostContext.safeAreaInsets`.

Two other mobile rules for full screen apply to her layout. Use the full viewport width, and support both portrait and landscape where it makes sense.